**Q: Since the skills in anthropics/skills come from Anthropic, I assume Claude behaves exactly as they show and I can drop them into a critical workflow untested. Correct?**

No. The README of the anthropics/skills repository carries a disclaimer in bold: "These skills are provided for demonstration and educational purposes only." It goes on to say that while some of these capabilities may be available in Claude, the implementations and behaviors you receive from Claude may differ from what the skills show. The skills are meant to illustrate patterns and possibilities. The README's instruction is to always test skills thoroughly in your own environment before relying on them for critical tasks.